Two parts of a comic-script editor need the agent's activity: the button that asks for new dialogue, and a side panel that only watches. The developer wonders whether they call different things.

Both use the same Python SDK method for a Claude Managed Agents session, `client.beta.sessions.events.stream(session_id=session.id)`. The button uses it stream-first: the `user.message` goes out inside the `with` block, before iteration starts. That order matters because a stream delivers only events that occur after it opens. The panel uses it standalone, with nothing in the block but the loop.

```python
# Stream-first
with client.beta.sessions.events.stream(session_id=session.id) as stream:
    client.beta.sessions.events.send(
        session_id=session.id,
        events=[{"type": "user.message", "content": [{"type": "text", "text": "Draft page 4"}]}],
    )
    for event in stream:
        ...

# Standalone
with client.beta.sessions.events.stream(session_id=session.id) as stream:
    for event in stream:
        ...
```

Either form should reconnect until it reads the status that ends the turn.